**Q: The milliseconds shown after an Inference hooks connection test don't match what my handler logs for itself. Which number is wrong?**

They may both be right, since they measure different spans. When **Test connection** succeeds on the Claude Enterprise Inference hooks settings page, the time it displays is the round trip as Anthropic measured it for that one test request to your AI security server. The request goes out on a new connection, so the figure includes the connection handshake as well as the exchange of the test prompt and the allow or deny verdict. A timer inside your handler doesn't cover that whole round trip. Read the displayed value as a single sample taken on a fresh connection.